**Click, type, submit in one turn, with early start on. Could the submit jump ahead of the typing?**

No. Early start is the tool runner option in the Python and TypeScript SDKs (`stream=True` with `run_tools_eagerly=True`, or `stream: true` with `runToolsEagerly: true`) that lets calls begin while Claude's response streams. It changes when a call can start and leaves the way the toolset runs it alone. The beta browser and computer toolsets each run their calls one at a time, in the order Claude wrote them. If the typing fails, that toolset's later calls in the turn are stopped, so the submit doesn't run. A call that did start can't be taken back, though.